**Troubleshooting: the Claude Tag API refuses a domain change that it has no power to make**

*Applies to:* the Claude Tag API beta (`anthropic-beta: experimental-claude-tag-2026-10-21`), available only to Claude Enterprise organizations.

Some domain entries, the Bundle rules that allow or block hosts, are outside the API's control. Two error codes point to that situation. Both have status `400`, like every domain error other than `domain_already_exists` (`409`). Expect the messages to say "Bundle Domain" or "network rule" where you would say domain entry.

**Symptom A: `domain_read_only`**

```text
the Bundle Domain is read-only
```

*Cause:* Your request updated or deleted an entry that is read-only.

*Fix:* Open claude.ai and edit or remove the entry there. When claude.ai doesn't list it, ask your Anthropic account team.

**Symptom B: `credential_host_restricted` on a domain entry request**

```text
match.hosts: a network rule of the organization that this API cannot change blocks requests to a host
```

*Cause:* Your request tried to allow a host, but the organization blocks that host through an entry that the API can't modify. The blocker could be a read-only entry, or it could sit in a Bundle that the API can't change.

*Fix:* Either remove the host from your request or change the blocking entry in claude.ai. A block entry that doesn't appear in claude.ai is a matter for your Anthropic account team.

**Telling them apart:** In symptom A, the read-only entry is the target of your request. In symptom B, a separate entry stands in the way of the host that you want to allow. The same code can also come from a credential request, where the message starts with `allowed_hosts` or `auth.token_endpoint` instead of `match.hosts`.